**Refusal fallbacks in batch jobs**

*I'm moving a nightly `claude-fable-5-2` workload to the Batches API. My plan is to copy the request bodies over unchanged, including `fallbacks`. Anything to watch for?*

Remove `fallbacks` first, because the Claude Batches API rejects that parameter. Server-side refusal fallbacks are the beta feature in which the Claude API re-runs a declined request on another model inside the same call. The advice to include `fallbacks` by default in `claude-fable-5-2` code fits calls such as `client.beta.messages.create` in the TypeScript SDK, but it can't be carried into a batch. Fallbacks are opt-in, and a refused request without them simply stops, so have the code that processes your batch results check for `stop_reason: "refusal"`.